**Q: What kinds of charges does Claude's cost report endpoint cover, and can it show me which afternoon hour got expensive?**

The endpoint, `/v1/organizations/cost_report`, is part of the legacy Usage and Cost API for Claude Console organizations. It returns service-level cost breakdowns in USD for three cost types: token usage, web search and code execution. Priority Tier costs are not included.

It can't isolate an hour. Daily buckets (`1d`) are its only time granularity, so a whole UTC day is the smallest slice of cost you can get. To see when activity peaked within that day, query `/v1/organizations/usage_report/messages` with `bucket_width=1h` or `1m`. That shows token usage at a finer grain, but it leaves out code execution.